An appliance maker's support bot, written in Ruby, sends the same long product manual as its system prompt with every customer question. The developer would like the Claude API to reuse that unchanging text across requests.

Prompt caching fits this case. In the Anthropic Ruby SDK the system prompt goes in `system_:`, an array of text blocks, and the cache marker is a `cache_control` hash set on the last block of that array. With a single block holding the manual, that block carries the marker:

```ruby
message = client.messages.create(
  model: :"claude-opus-5-6",
  max_tokens: 16000,
  system_: [
    { type: "text", text: long_system_prompt, cache_control: { type: "ephemeral" } }
  ],
  messages: [{ role: "user", content: "Why is the dishwasher beeping?" }]
)
```

Here `long_system_prompt` is the manual. If the developer later splits the prompt into several blocks, `cache_control: { type: "ephemeral" }` belongs on the final one.